**A short vocabulary for Claude's text editor tool**

Five terms cover most of what appears when an application uses the text editor tool through the Claude Messages API. The tool lets Claude view and modify text files, and it is a client-side tool that runs in your environment.

**Schema-less tool.** A tool whose input schema the developer does not write. Other tools need an input schema from you. The text editor tool's schema is built into Claude's model, so there is nothing to supply, and the schema can't be modified.

**Command.** The `command` field in a tool call's `input`, which selects the operation. Your handler needs one case for each of four values:

| `command` | What the handler does |
|---|---|
| `view` | Reads the file and returns its contents |
| `str_replace` | Swaps text in a file for new text |
| `create` | Makes a new file |
| `insert` | Adds text at a location in a file |

**`tool_use` block.** An entry in a response's `content` array that describes one tool call. For this tool its `name` is `str_replace_based_edit_tool`. It can share the response with a `text` block: when `claude-opus-5-6` asked to repair a missing colon in `primes.py`, its response held a `text` block describing the problem and then the `tool_use` block requesting the change.

**`stop_reason: "tool_use"`.** The value on a response in which Claude requests an edit. The file has not changed at this point, because your application performs the edit and reports the outcome.

**`stop_reason: "end_turn"`.** The value on the closing response in the same `primes.py` session. After `claude-opus-5-6` learned that its `str_replace` had succeeded, it answered with one `text` block explaining the fix and requested no further tool call.